# Troubleshooting: `list_sessions()` shows nothing (Claude Agent SDK, Python)

`list_sessions()` scans a project's transcript directory and returns metadata for each stored conversation, newest first:

```python
from claude_agent_sdk import list_sessions

sessions = list_sessions(directory=DEMO_DIR)  # DEMO_DIR is the project path
```

When the function is missing or the sessions you expect are absent, check these causes in order.

**The SDK is too old.** Session management functions were added to the `claude-agent-sdk` package in v0.1.51. Upgrade with `pip install -U "claude-agent-sdk>=0.1.51"`.

**No conversation has happened yet.** The function is a reader. It surfaces transcripts that `query()` or the Claude Code CLI wrote earlier, so a fresh project has nothing to show until at least one conversation has run there.

**The directories don't match.** The `cwd` option of `ClaudeAgentOptions` declares which project directory a conversation belongs to, and its transcript is filed at `~/.claude/projects/<encoded-cwd>/<session-id>.jsonl`. Calls that share a `cwd` share a bucket, and that bucket is what `list_sessions(directory=...)` reads. Pass the same path to both. A path built with `Path("session_browser_demo").resolve()` depends on the working directory of the process or notebook kernel, so print it and compare.

**The run never produced a result.** Confirm that the conversation completed by watching for a `ResultMessage`, which carries the session ID:

```python
from claude_agent_sdk import ClaudeAgentOptions, ResultMessage, query

opts = ClaudeAgentOptions(cwd=DEMO_DIR, max_turns=1)
async for msg in query(prompt="Write a haiku about merge conflicts.", options=opts):
    if isinstance(msg, ResultMessage):
        print(msg.session_id, msg.result or "")
```

If no `ResultMessage` arrives, check the API key and the SDK version. An empty `msg.result` is a separate matter, handled by the `or ""` fallback.